**The Electron API Reference in the Zoom Plugin**

Anthropic's knowledge-work-plugins repository on GitHub includes a partner-built Zoom plugin, a Claude plugin for planning, building, and debugging Zoom integrations. One of its stated aims is to route a user into the right Zoom references without making that user read the whole documentation tree first. The plugin's Meeting SDK skill keeps a short index for the Electron version of Zoom's Meeting SDK, titled "Electron API Reference" and stored at `partner-built/zoom-plugin/skills/meeting-sdk/electron/references/electron-reference.md`.

The index begins by naming its three primary crawled references:

- `raw-docs/developers.zoom.us/docs/meeting-sdk/electron.md`
- `raw-docs/developers.zoom.us/docs/meeting-sdk/electron/download-and-install.md`
- `raw-docs/marketplacefront.zoom.us/sdk/meeting-sdk/electron/index.md`

It then describes what the reference set covers. According to the file, the set includes module docs in five groups. Auth and SDK bootstrap come first, followed by the meeting service and feature controllers. Settings controllers make up a third group, and raw data and advanced modules a fourth. The fifth is the generated JS wrapper documentation.

The Electron API Reference names these groups without describing the individual modules inside them. For navigation it hands the reader to a second file, the Module Map, which it links as `module-map.md`. Its instruction is to use that map to navigate quickly by feature area. The two files therefore have different jobs: `electron-reference.md` states which crawled pages are primary and which kinds of module docs exist, while `module-map.md` is the place to go when looking for a particular feature area of the Electron Meeting SDK.